**Which control actually restrains the agent?**

Restraint in a hill-climbing loop on a Claude-powered app comes from how narrowly the user's session approval is drawn, namely a single eval runner command on the allowlist. A hash comparison cannot supply it: if an agent has the same write access as the user, the comparison has no means of holding it back. In `/claude-api hillclimb` that comparison serves as a change detector added above the allowlist, and the eval scaffold calls it the harness-integrity gate.